**Picking up the conversation in a forked session**

After copying a session with the Python Agent SDK, you keep talking in the copy by resuming it under its new UUID. That UUID is the `session_id` of the `ForkSessionResult` that `fork_session()` hands back, and it goes into the `resume` option. File checkpoints from the original session don't carry over, which rules out rewinding the fork to any checkpoint taken before the fork.

```python
import asyncio
from claude_agent_sdk import ClaudeAgentOptions, fork_session, query


async def main():
    forked = fork_session(
        "550e8400-e29b-41d4-a716-446655440000", title="Try the OAuth approach"
    )
    options = ClaudeAgentOptions(resume=forked.session_id)
    async for message in query(prompt="Continue with OAuth", options=options):
        print(message)


asyncio.run(main())
```